A cron job that sweeps abandoned uploads and stale reports is standard on every bucket at an audiobook publisher. Its developer wonders whether to extend the job to the Amazon S3 bucket that the publisher holds for Enterprise Frontier Safeguards (EFS) on Claude Platform. The bucket's lifecycle rules, created by the EFS Terraform file, already do this cleanup with fixed settings:

| What | Where | Setting |
|---|---|---|
| Noncurrent (replaced or deleted) versions | `slab/`, `media/`, `inventory/` and the same folders under `safeguards-data/` | 3 days |
| Current inventory reports | `inventory/`, `safeguards-data/inventory/` | 14 days |
| Incomplete multipart uploads | Whole bucket | Aborted 7 days after initiation |
| Expired delete markers | Whole bucket | `expired_object_delete_marker = true` |

The last row is the rule `anthropic-expire-delete-markers`. No variable controls these values, and a bucket that lacks a required rule or adds an expiry rule fails the Claude Console's "Test setup" or a later check.